**`client.messages.create` with adaptive thinking and tools**

`client.messages.create` in the Anthropic Python SDK sends a Messages API request, and one call can carry both adaptive thinking and tool definitions. For Claude Sonnet 5.5, with `tools` as the list of tool definitions and `user_message` as a dictionary with `role` and `content`:

```python
response = client.messages.create(
    model="claude-sonnet-5-5",
    max_tokens=16000,
    thinking={"type": "adaptive", "display": "summarized"},
    output_config={"effort": "xhigh"},
    tools=tools,
    messages=[user_message],
)
```

The `thinking` argument enables adaptive thinking with summarized reasoning text, `output_config` sets how hard the model thinks, and `max_tokens` must cover thinking tokens too.